**Q: New to plugins here. Apart from the skill, what else is listed as included in Sales Analytics Agent?**

The "What's included" part of the Sales Analytics Agent listing on the Claude marketplace shows three more entries after the salesforce-ask skill:

- **PostToolUse**, described as "Runs after a tool call"
- **SessionEnd**, described as "Runs when a session ends"
- **UserPromptExpansion**

The descriptions of the first two state when each one runs: PostToolUse follows a tool call, and SessionEnd comes at the close of a session. These entries sit alongside salesforce-ask, the skill that guides Salesforce pipeline reviews. The plugin as a whole is meant to help you prepare for such a review by showing what is open, what changed and which deal to discuss first.